**Leaf version `0x01`**

Version `0x01` is a leaf schema of the Access Transparency transparency log, which is in beta and is read through the Claude Compliance API. A leaf is the log's record of one event. This version has 11 required fields and no optional field:

* `id`, `type`, `created_at`, `accessed_at`
* `organization_id`, `organization_uuid`, `workspace_id`
* `accessor_department`, `reason_code`
* `actor`, with nested `type` and `email_address`
* `resource_details`, with nested `type`, `id`, and `parent`

An entry under this version is the byte `0x01` followed by the canonical JSON of these fields.